**Q: What do I actually log for preserved-thinking mismatches?**

Log the `input_transformations` entries or the 400 errors, and keep logging whichever `prefix_mismatch_behavior` value you run. Preserved thinking on the Claude API (Claude Haiku 5.5 and Claude Fable 5.2 are among the models that have it) checks that the `system` prompt, `tools` and earlier messages still match what each `thinking` block's `signature` recorded. With `"drop_block"`, the request is served and the reasoning after the edit is lost, so the `input_transformations` entries are the record to keep. With `"error"`, the request fails, so capture the 400s. Picking a setting doesn't fix the underlying edit, and the logs show whether it still occurs.